During code review at a moving company, a reviewer spots one camelCase key in an otherwise snake_case Ruby request to Claude and suggests renaming it `additional_properties` for consistency. The request turns customers' quote inquiries into fixed fields.

The rename would be a mistake. The call uses structured outputs, the Claude API feature that makes a response follow a JSON schema, and two naming systems meet in it. Request parameters of the Claude Ruby SDK, such as `max_tokens` and `output_config`, are snake_case. The `schema` hash holds JSON Schema, whose keyword keeps its own spelling, `additionalProperties`. It must be `false` on every object.

```ruby
response = client.messages.create(
  model: Anthropic::Model::CLAUDE_OPUS_5_6,
  max_tokens: 1024,
  messages: [{ role: "user", content: "Extract: moving from Leeds, need packing help." }],
  output_config: {
    format: {
      type: "json_schema",
      schema: {
        type: "object",
        properties: {
          origin: { type: "string" },
          packing_needed: { type: "boolean" }
        },
        required: ["origin", "packing_needed"],
        additionalProperties: false
      }
    }
  }
)
```